The Helm install finished, yet a library's catalog assistant gets no answer when a Messages API request points at the catalog MCP server through its tunnel URL. The developer cannot tell whether the network, the certificate or the route name is at fault.

Those three suspects match the scope of Anthropic's Troubleshooting guidance for MCP tunnels on Claude Platform (research preview), which helps diagnose connectivity, TLS and routing issues. The first step is reading the logs of both containers in the tunnel pod:

```bash
kubectl -n mcp-tunnel logs deploy/mcp-tunnel -c mcp-proxy
kubectl -n mcp-tunnel logs deploy/mcp-tunnel -c cloudflared
```

On connectivity, the cluster needs outbound access to `api.anthropic.com` on 443 TCP and to the tunnel edge on 7844 TCP and UDP. On routing, `<route>` in `https://<route>.<your-tunnel-domain>/<path>` must be a key from `gateway.config.routes`, and the MCP server must be reachable from the cluster at the configured address.